During code review at a construction scheduling company, an engineer notices that a Go pull request lists the address of the crane-booking tool server but leaves `Tools` empty. The author thought the address was enough for Claude to use it.

The request is half finished. The MCP connector, a beta feature of the Claude API for using tools on an MCP server, needs two halves in the same `client.Beta.Messages.New` call. One is an `MCPServers` entry. The other is a `BetaMCPToolsetParam` in `Tools` whose `MCPServerName` names that same server.

```go
Betas: []anthropic.AnthropicBeta{anthropic.AnthropicBetaMCPClient2025_11_20},
MCPServers: []anthropic.BetaRequestMCPServerURLDefinitionParam{
    {URL: "https://mcp.example.com/mcp", Name: "crane-bookings"},
},
Tools: []anthropic.BetaToolUnionParam{
    {OfMCPToolset: &anthropic.BetaMCPToolsetParam{MCPServerName: "crane-bookings"}},
},
```

The reviewer asks for the toolset entry and checks that `Name` and `MCPServerName` both read `crane-bookings`.